**The Admin API says our encryption key validates fine, yet the analytics team's Claude workspace keeps erroring. How can both be true?**

The external key validate endpoint tests one workspace at most. A `success` can therefore coexist with your key management service (KMS) refusing other workspaces, as happens with an AWS key policy that lists workspaces.

To find every workspace affected by that customer-managed encryption key:

1. List your workspaces with `include_default=true`.
2. Keep those whose `external_key_id` is the key's `ekey_` ID.
3. Send a Messages API request in each, using an API key that can act in that workspace.

Run these steps whenever validation succeeds after an `external_key.failed` or `external_key.recovered` organization webhook (beta, Claude API). Requests can succeed for up to 1 hour after a key stops working, so an early success isn't conclusive.